# Decision guide: which Claude Agent SDK function should read a stored session?

The Python Claude Agent SDK (`claude-agent-sdk` v0.1.51 and later) has three functions for reading the transcripts that conversations leave on disk. Choose by what your app already knows and what it has to display.

| Your situation | Function |
|---|---|
| You need rows for a session picker | `list_sessions()` |
| You hold one session ID and need its metadata | `get_session_info()` |
| You hold one session ID and need the conversation | `get_session_messages()` |

**Many sessions.** Use `list_sessions()`, and add `limit` and `offset` when the history is long. With 20 rows per page, the second page is `list_sessions(directory=DEMO_DIR, limit=20, offset=20)`. Pickers usually load page one first and ask for more while the user scrolls.

**One known session, metadata only.** An app often keeps a session ID in its own database next to a user record. In that case `get_session_info()` costs less than listing every session to find one row. The result carries `session_id`, `summary`, `first_prompt`, `created_at` and `file_size`. The creation time is a millisecond timestamp and the size is in bytes.

```python
from datetime import datetime
from claude_agent_sdk import get_session_info

def describe(session_id: str, directory: str) -> None:
    info = get_session_info(session_id, directory=directory)
    print(info.session_id, info.summary)
    print(info.first_prompt)
    print(datetime.fromtimestamp(info.created_at / 1000))
    print(f"{info.file_size:,} bytes")
```

**One known session, full conversation.** When the user clicks a session and expects to read it, call `get_session_messages(session_id, directory=...)`. It reconstructs the chain of messages from the transcript and returns user and assistant turns in sequence. Because it is a pure file read, you don't start the agent just to show history.